Cleaning up old Compliance Access Keys starts with a list that includes the ones that no longer work. Anthropic's Compliance API keeps both kinds visible: keys limited to the retired `read:compliance_org_settings` scope, and deactivated keys flagged `is_active: false`. One request against any linked organization is enough, since the list spans the parent organization. A key for one organization is the exception and sees that organization's keys alone. You find the list in `api_keys`, part of the effective organization settings response.